An engineering manager wants to write her working-memory file by hand and needs to know how to lay it out.

The memory-management skill in Anthropic's productivity plugin provides a `CLAUDE.md` template with five sections: Me, People, Terms, Projects and Preferences. Me holds her name, role, team and one sentence about her work. People, Terms and Projects are tables, and each ends with a pointer to fuller files. An excerpt from the template, with sample names:

```markdown
## Projects
| Name | What |
|---|---|
| **Phoenix** | DB migration, Q2 launch |
| **Horizon** | Mobile app redesign |
→ Details: memory/projects/
```

The People table ends with `→ Full list: memory/glossary.md, profiles: memory/people/`, and the Terms table ends with `→ Full glossary: memory/glossary.md`. Preferences is a list, with sample entries such as "No meetings Friday afternoons."